**I assumed that unpausing my agent would restart its workflow runs, but they're just sitting there. We run Claude Managed Agents self-hosted. What am I missing?**

Unpausing the agent doesn't resume its runs. A workflow run that was paused along with the agent remains paused even after the agent's `status.type` returns to `active`. To get one moving, send a message to the session that owns the run and ask the agent to resume it.

Watch the clock while runs wait, because the time a run spends paused is counted toward its time limit. If a run hits that limit and ends after the unpause, the agent can start a turn with no message.